Skill content scanning is a complement to manual review in Claude Enterprise, and it does not replace that review. Each scan of a custom Agent Skill uploaded or edited in claude.ai or Claude Cowork checks for signs of malicious behavior. Among those signs are hidden code execution, transfer of your data to an outside service, and instructions that tamper with Claude's safeguards. An organization with scanning available should turn it on and continue to complete the review checklist, the eight vetting steps done before a Skill is deployed.